**Q: A friend told me about Claude Tag and said it comes with any Claude plan. Before I pitch it to my manager, which plans is it actually on?**

Your friend's version is too broad. The plans that Claude Tag is available on are Team and Enterprise, so confirm that your organization has one of those two before you pitch it. Claude Tag is the Slack integration that runs `@Claude` in a team's channels as the organization's shared identity, with access configured by admins. On a Team or Enterprise plan, the next step is the Claude Tag documentation on claude.com, which explains how to set it up and start using it.